**After my client sends `subscriptions/listen`, how can it tell that the subscription is live and that the server will really send what I asked for?**

Wait for `notifications/subscriptions/acknowledged`. In the Model Context Protocol (MCP) 2026-07-28 specification, this server-sent message (schema type `SubscriptionsAcknowledgedNotification`) does two jobs. It confirms that the `subscriptions/listen` subscription has been established, and it reports which notification types the server agreed to honor.

The honored types appear in `params.notifications`, and they are a subset of what you requested. Only types the server actually supports are included. If your client asked for `promptsListChanged` and the server has no prompts, for example, that type is left out of the acknowledgment.